**Decision guide: observing Claude API traffic from a C# application**

The Anthropic C# SDK gives you three ways to see what happens on a request, and each answers a different need.

**You want a log of requests.** The SDK offers no logging option to switch on. Write a middleware using `Handler.Create()`, then set it in `Handlers` when constructing the client.

**You want traces in an observability platform.** Use OpenTelemetry. Your application registers the SDK's sources with its OpenTelemetry tracer provider by calling `AddSource("com.anthropic.sdk.csharp*")`. With that in place, the SDK emits one span for each request it sends.

**You want your code to examine one response.** Insert `WithRawResponse` before the HTTP method call, on the client or on a service. That gives access to the headers, the status code and the raw body, and `RawMessage` holds the `HttpResponseMessage`. How you get typed data afterward depends on the kind of call:

| Call | Conversion | Result |
| --- | --- | --- |
| `client.WithRawResponse.Messages.Create(parameters)` | `await response.Deserialize()` | a `Message` |
| `client.WithRawResponse.Messages.CreateStreaming(parameters)` | `response.Enumerate()` | an `IAsyncEnumerable` |

The streaming row looks like this in code, where `parameters` is your request object:

```csharp
var response = await client.WithRawResponse.Messages.CreateStreaming(parameters);
await foreach (var item in response.Enumerate())
{
    Console.WriteLine(item);
}
```

Logging is configured at client creation and tracing on the tracer provider, whereas raw access is written into the individual call that needs it.